At an agricultural equipment maker, engineers run Claude Code through Amazon Bedrock and analysts use Cowork through Google Cloud's Agent Platform, both in environments that keep no prompts. The platform owner wants both groups on a Mythos-class model and starts hunting for a switch in Anthropic's console.

The switch is in the cloud environment. Claude Code on Amazon Bedrock or Google Cloud's Agent Platform uses the organization's cloud credentials, so it follows that environment's retention setting, and the same applies to Cowork accessed through either provider. Covered models (Mythos-class models and similarly capable future models that Anthropic designates) require 30-day retention of prompts and outputs from June 9, 2026. She therefore has to enable retention in each cloud environment that currently has zero data retention. Retained data stays in the provider's environment.